**Intermediate results in SEP-1686**

Intermediate results were a future extension, not a feature, in SEP-1686, the Model Context Protocol (MCP) tasks proposal created 2025-10-20. Its task model returned results only when a task completed. The extension would have covered streaming analysis results as they became available, reporting finished phases of multi-step operations, and offering preview data during processing. A server would send multiple result notifications or response messages tied to the same task ID. SEP-1686 is a historical record, and the current MCP specification is authoritative.